**Q: I set `ANTHROPIC_MODEL` in my project's settings. Will background sessions in that repo pick it up, or does that only work for interactive runs?**

Background sessions pick it up. A Claude Code background session, the kind you manage in agent view (`claude agents`, a research preview), reads its settings from the directory it runs in. The result is the same as if you had started `claude` in that directory with whatever configuration flags the session carried over.

That includes `env` values in project settings. An `ANTHROPIC_MODEL` variable or a provider variable placed there applies to every background session running in that directory, not just the next one you dispatch. If two background sessions run in different directories, each reads the settings of its own directory.